**My connector's skill bundles icons, web fonts and a short demo video. I assumed Anthropic inspects every single file before Claude Code loads the skill. Is that right?**

Not every file. When Anthropic runs its security scan on MCP skills, which are skills served to Claude Code by an MCP server, the scan can skip these types:

- Images and documents: PNG, JPEG, GIF, BMP, ICO, SVG, PDF
- Fonts: WOFF, WOFF2, TTF, EOT
- Audio and video: MP3, MP4, WAV, AVI, MOV
- Common dependency lock files

Icons, fonts and video in those formats may therefore go unexamined. The scan applies only to skills from some connectors, such as third-party Anthropic Directory connectors added on claude.ai. Servers can change skills at any time, so users should add only servers they trust.